**Screen by screen: what appears during Claude Platform on AWS sign-up**

Subscribing to Claude Platform on AWS, the Anthropic-operated Claude API billed through AWS Marketplace, passes through several screens. A few of them look worse than they are.

*The first submit.* A banner may read "Sign-up failed: Failed to enable OutboundWebIdentityFederation". Enabling that IAM setting can take a moment to take effect, so click **Continue** a second time.

*The wait.* While AWS provisions the account, the page displays **Sign-up in progress**. The banner is static and has no progress bar, and sign-up takes a few minutes.

*The setup link.* Anthropic organization setup starts from a link sent to the email address that was entered. If following it leads to "Signed in as a different account", click **Log out and continue**. The page then reauthenticates with the entered address.

*The workspace.* After account setup is complete, the workspace is created from the AWS Console. All AWS commercial regions are supported, and each workspace is bound to exactly one of them. Its ID is listed under **Workspaces** both on the AWS Console service page and in the Claude Console.

*The sign-in redirect.* A "Not found" message might show briefly during sign-in. It can be dismissed.

*The Usage page.* An empty Usage page right after the first API call is not by itself a sign of failure, because usage data can take a few minutes to appear in the Claude Console.